Before an AI assistant can do anything with a person's MindMeister mind maps, two things are needed: a connection to that person's workspace and an authorization. The connection is supplied by the MindMeister MCP server, which the MindMeister plugin for Claude describes as joining the workspace to the assistant. Its listed capabilities are all framed as available "once authorized."